Researchers who want to get ready for project crises before they happen, and to treat them as opportunities once they arrive, have dedicated guidance in Anthropic's Bio-Research plugin. That guidance is a reference file belonging to the plugin's scientific-problem-selection skill, published in the anthropics/knowledge-work-plugins GitHub repository. It treats crises as inevitable and is titled Skill 6: Adversity Response Planning, with the subtitle "The Adversity Feature".